**Identifying the author of a memory change**

A person editing a memory, for instance through the Anthropic Console, is recorded as a `user_actor` with a `user_...` value in `user_id`. An agent in a session becomes a `session_actor` with a `sesn_...` `session_id`. A direct API call is an `api_actor` whose `api_key_id` (`apikey_...`) names the key and not its secret. A workload using a service account, such as through Workload Identity Federation, is a `service_account_actor` with a `svac_...` `service_account_id`. The Claude API's beta List Memory Versions endpoint puts this in each version's `created_by`, which is `null` for an unrecorded author.